Site supervisors at a construction firm start tasks with Claude from their phones, and the office team starts others from Slack. The developer of the firm's project-records tool wants those transcripts but has no employee laptop to collect them from.

For Claude Enterprise, the Compliance API's remote session endpoints return them. They serve transcripts of Cowork sessions started on claude.ai web or mobile and of Claude Tag sessions started in Slack. Remote sessions run in the cloud in Anthropic-managed environments, and Claude Tag sessions can also run on a self-hosted runner pool. Sessions in the new projects experience count as remote sessions too, wherever they run.

The tool needs a Compliance Access Key carrying the relevant scope. It should also pace its calls, because the remote session endpoints carry a second request budget on top of the shared limit of 600 requests per minute per parent organization.